An engineer at a game studio has a dialogue-writing tool on Microsoft Foundry (hosted on Anthropic), using Claude Opus 5.6. Her retry code already gets cheaper second attempts after a refusal. Now the studio wants to move to Microsoft Foundry (hosted on Azure), and she assumes the discount carries over unchanged.

The discount is fallback credit, a beta Messages API feature: a refusal's token lets a retry on another model pay cache-read prices for content the first model read from its cache. The two Foundry hosting options support different models. The Anthropic-hosted list has Claude Fable 5.2, 5.1 and 5, Claude Mythos 5.2 and 5.1, Claude Opus 5.6, 5.5 and 5, and Claude Sonnet 5.6 and 5.5. The Azure-hosted list drops every Fable and Mythos model, plus Claude Opus 5.6.

To keep the credit after moving, she chooses among Claude Opus 5.5, Opus 5, Sonnet 5.6 and Sonnet 5.5.